**Deciding where a shared instruction file goes**

Before sending Claude stored memory or a file such as a `CLAUDE.md` or `AGENTS.md` that other people can change, ask whether the user would expect Claude to trust it. If the answer is no, indirect prompt injection is the concern, and three places in a Claude API request are ruled out: a `role: "system"` message, the text of a user message, and the `system` field of a new conversation. From the very first version onward, that text travels only inside a `tool_result` block.